A UI developer is writing the stylesheet for a project management app and needs to decide on fonts, heading sizes and line spacing. The Canopy build plan, stored as `prompts/canopy/BUILD_PLAN.md` in Anthropic's archived riv2025-long-horizon-coding-agent-demo repository, fixes these choices:

```
Headers: "Space Grotesk", system-ui, sans-serif
Body: "DM Sans", system-ui, sans-serif
Monospace: "JetBrains Mono", "SF Mono", monospace
```

The plan describes Space Grotesk as geometric and modern and DM Sans as clean and readable. JetBrains Mono is the first monospace choice, with SF Mono as its fallback. Page titles are 24px at font-weight 600, and body text is 14px at font-weight 400. Line heights come in three steps: tight 1.2 for headers, normal 1.5 for body, and relaxed 1.7 for descriptions and long text. A long issue description would therefore be set in DM Sans with 1.7 line height.